**The sign-off screen is gone: were the records wiped?**

Returning from leave, the developer of a museum audio-guide app can no longer reach the security sign-offs he entered in claude.ai. A colleague mentions that the feature was switched off, and he starts rebuilding the list from memory.

He can stop. The feature is Security posture, and his entries are attestations, which record how an organization stands on a security control. When Security posture is turned off, or is not available to an organization, Anthropic keeps each attestation's fields (value, dates, account and so on) and its comment (the saved written answer).

Access is what changes. For as long as Security posture is off or unavailable, nobody can see attestations or comments on the Security posture page, and nobody can clear them there either. Switching it off is therefore no substitute for clearing.